An instruction placed midway through a chat as a `system` or `developer` message does not keep its position when the OpenAI SDK calls Claude through the compatibility layer. OpenAI's API accepts those two roles anywhere in the conversation, but the layer gathers them all into one string, separated by one `\n`, and supplies it before all other messages as the Claude API's top-level `system` field. Their `content` is carried over in full, while any `name` is disregarded. This relocation is called hoisting.